An operations analyst at a meeting-notes platform on the Claude API opens a spreadsheet to grade which customers qualify for the company's no-retention option. Then a colleague forwards a message from Anthropic saying that the platform's customers apply to Anthropic for it.

The message makes the spreadsheet unnecessary. The option is zero data retention (ZDR), and offering it to end customers (customers who use Claude through the platform) in promptable offerings on certain models is part of setting up user profiles, the feature that lets Anthropic tell each end customer's traffic apart. Eligibility follows one of two paths. On one, the company checks which end customers are eligible. On the other, Anthropic has told the company that its end customers apply to Anthropic for ZDR, and the company doesn't check them itself. The forwarded message puts this platform on the second path.